Samsara MCP, a Claude marketplace plugin that connects Claude to a Samsara account, includes a route to the Samsara Assistant. According to the plugin's listing, a user can ask the Samsara Assistant a question in plain language and get a written answer. The plugin's list of five tools includes one named `samsara_assistant`. This sits beside other listed fleet capabilities such as weekly reports, alerts and lookups.